Which OAuth scope a Zoom Meeting SDK bot needs depends on the token it will use to join. To attribute the bot to a user who is attending the meeting, the app obtains an On-Behalf-Of (OBF) token, and the scope for that is:

```
user:read:token
```

To prove instead that the bot is authenticated as a given Zoom user, the app obtains a Zoom Access Key (ZAK) token, whose scope is:

```
user:read:zak
```

Both pairings come from the OAuth scopes summary in the Zoom plugin's bot authentication guide, found in Anthropic's knowledge-work-plugins repository.